Claude in Microsoft Foundry has two hosting options, and Anthropic gives guidance on which to pick. It recommends "hosted on Azure" when running in the customer's Azure environment matters, with Azure authentication, billing, governance and a US data zone. It recommends "hosted on Anthropic" when a customer needs the full set of API features or a model that is not yet available on Azure.